**Package mirror in the Claude Science move**

An organization's package mirror, as configured in the standalone Claude Science app, is one of the few settings that carries over to Claude Science in Claude. It transfers to the virtual machine on members' computers. HIPAA organizations are the exception, and for them the mirror doesn't carry over. Most other organization settings from the app, including Modal, NVIDIA BioNeMo NIM, and custom connector settings, don't come along.